To stop a prepaid-billing organization from sharing its Claude Code sessions with Anthropic, an admin with authority to enter into agreements for the organization starts on the Data privacy page of the Claude Console, scrolling down if a Data controls page appears in its place. There the admin locates "Join our Development Partner Program to help improve Claude," selects "Leave," and confirms with "Leave Development Partner Program." Rejoining through the Console isn't possible afterward, and data already shared is kept for up to two years. This procedure opts the account out of the Development Partner Program.